**Measuring a paused turn before resuming it**

A developer can check the size of a resuming Claude API request first and still continue the turn with the same resumption token, because the check leaves that token usable. The resulting number takes in the block that was incomplete when the turn paused. To get it, send the request to the token counting endpoint with this field, part of the Resumable Messages beta (header `resumption-2026-10-08`):

```json
"resumption": { "type": "enabled", "token": "Er0BCkYIBxgC..." }
```